Only the buyer's own report turns a drafted supplier email into a sent one in the Claude for Manufacturing plugin's supplier-quote-request skill. Because the buyer sends every email, the skill waits for that statement and then stores it in the buyer's wording, together with the date the buyer supplied. The earliest of these reported send dates has a further role, closing the handoff segment of Chain 5, and it goes by the name `rfq_issued_at`.